Priya runs the backend for a small booking app whose database lives on Xata. She works in Claude for much of the day and would like to look after her database from there too: the projects, the Postgres branches, the table structure and the stored records. She asks a colleague whether anything in Claude's marketplace covers this.

The colleague points her to the Xata plugin. Its listing at claude.com/marketplace/plugins/xata describes it this way: "Manage Xata projects, Postgres branches, schemas, data, and platform resources through the Xata MCP server." That names five areas, and Priya's needs fall within them. The management happens through the Xata MCP server, which is the route the plugin uses for this work. To get it, Priya opens the listing and selects "Add to Claude", a link that opens in a new tab.